Laura Liibbe, Senior Director of Product at the National Domestic Workers Alliance, reported how trust changed during the beta of Ask Aya, the organization's Claude-based tool. "Almost half of our beta testers came into testing very skeptical of AI," she said, "and 50% left feeling more comfortable using Ask Aya than any other chatbot." She also said that among participants who expressed low trust in AI, 93% took concrete workplace action after using Ask Aya.